**`inline-tools-2026-09-15` has the later date, so it must work everywhere the July header does. Safe to hardcode it?**

Not across all platforms. Both beta headers turn on Claude's mid-conversation tool changes, which add or withdraw tools between turns without editing `tools`, but the July header reaches further.

`mid-conversation-tool-changes-2026-07-01` is supported on the Claude API, Amazon Bedrock, Claude Platform on AWS, Claude Models on Google Cloud (both Anthropic managed and Google managed) and Microsoft Foundry.

`inline-tools-2026-09-15` is supported on the Claude API, Claude Platform on AWS, Claude Models on Google Cloud (Anthropic managed) and Microsoft Foundry. It is missing from Amazon Bedrock and Google managed Google Cloud.

Choose per platform: send `inline-tools-2026-09-15` wherever both are accepted, and the July header on the other two. The beta covers the same models as mid-conversation system messages.